Model support for adaptive thinking, a stable feature in which Claude decides on each request whether to think and for how long, covers these IDs:

- Fable: `claude-fable-5-2`, `claude-fable-5-1`, `claude-fable-5`
- Mythos: `claude-mythos-5-2`, `claude-mythos-5-1`, `claude-mythos-5`, `claude-mythos-preview`
- Opus: `claude-opus-5-6`, `claude-opus-5-5`, `claude-opus-5`, `claude-opus-4-8`, `claude-opus-4-7`, `claude-opus-4-6`
- Sonnet: `claude-sonnet-5-6`, `claude-sonnet-5-5`, `claude-sonnet-5`, `claude-sonnet-4-6`
- Haiku: `claude-haiku-5-5`